**Previewing deletions before removing custom skills**

When testing is over, custom skills for Claude do not have to stay in the workspace; they can be removed selectively. Because removal in the Claude Cookbook's custom skills notebook is permanent, its cleanup code lists the would-be deletions by default and removes nothing. Real deletion requires an explicit `dry_run=False`, and it targets only the skills that the notebook created. The Python helper with this behavior is `review_and_cleanup_skills`, which takes an Anthropic client.

```python
# Preview (the default)
review_and_cleanup_skills(client, dry_run=True)

# Permanently delete the notebook's skills
review_and_cleanup_skills(client, dry_run=False)
```